**I see two restart deadlines in Claude for Government's Config page. Aren't they the same thing?**

They control different restarts of Claude Desktop.

**Restart deadline for updates** is about new versions. It sets how long a downloaded update can wait before Claude Desktop restarts to install it, and accepts 1 to 72 hours.

**Restart deadline for configuration changes** is about settings. It sets how long a member can put off restarting Claude Desktop after the app detects a configuration change, and accepts 0 to 336 hours, which is 14 days. This one requires Claude Desktop 1.40609.0 or later; earlier versions ignore it.

If you leave either unset, Claude Desktop's own default applies.